**Q: First time doing this. How do I create the Claude app in Okta, and do I pick SAML or OIDC?**

Open the Okta Admin console and go to **Applications → Applications → Create App Integration**. Okta then asks for the single sign-on (SSO) method. Both "SAML 2.0" and "OIDC" are options for Claude, and SAML 2.0 is the recommended one. After choosing, name the app "Claude" and click "Next." These steps are the same whether you're setting up SSO for a Claude Team plan, an Enterprise plan, or a Console organization with a parent organization. With SAML 2.0 selected, you continue by filling in Okta's **Configure SAML** tab with values from Claude's WorkOS setup flow.